**Where do values from `applyFlagSettings()` sit in settings precedence? I also pass `settings` to `query()` at startup and want to know which wins.**

The later call wins over your startup values. In the TypeScript Agent SDK, the `Query` method `applyFlagSettings()` writes to the flag-settings layer, the same tier as programmatic options. What you pass is merged over whatever the inline `settings` option of `query()` set at startup.

`effortLevel` is an exception to the normal tiers. The level you pass replaces one that came from `--effort` or from settings, and that includes managed settings.

The method is available only in streaming input mode, and it exists only in the TypeScript SDK.